Sofia is writing a bot that will process the picture and sound of meetings for a media analysis startup. Before coding, she has three questions: which capture method to use, what permission the bot needs, and whether sound can be captured too.

One document addresses all three. The zoom-meeting-sdk-windows skill, part of the partner-built Zoom plugin in Anthropic's knowledge-work-plugins GitHub repository, includes a Raw Video Capture guide at `examples/raw-video-capture.md`, which it calls a complete video workflow for the Zoom Windows Meeting SDK.

The guide compares the Recording and Streaming approaches to capturing video. It lays out the permission requirements, which involve the host and OAuth tokens. It also covers audio PCM capture. The skill lists this guide first for anyone who wants to capture video or audio, and notes that it explains the YUV420 format.